**`compartment_id` and key validation on Claude Platform on AWS**

`compartment_id`, the encryption compartment identifier exposed by the Anthropic Terraform provider's `anthropic_workspace` data source, has an extra role on Claude Platform on AWS. According to the provider's documentation, that platform has no separate validation value for a customer-managed encryption key (CMEK). The organization's own key is validated against the Workspace's own `compartment_id` when it is attached, so a key policy that uses the compartment condition needs this value added before the key is attached. For organizations not on that platform, the required key configuration in the CMEK integration guide includes a separate value used during key validation.